A retail analyst, Noor, inherited a 2024 pipeline that produced sales forecasts and tailored promotional copy for thousands of stores. She wondered why its author had not simply picked Claude 3 Haiku for such a large volume of work.

The pipeline used Claude 3 Sonnet, and that matched the guidance of the time. According to the evaluation set of the Claude Cookbook's Retrieval Augmented Generation guide (July 2, 2024), written for the Claude 3 models, Claude 3 Sonnet gave the best balance of intelligence and speed for high-throughput tasks, meaning jobs with a large volume of work to process. Sales forecasting and targeted marketing were the named examples.

In the guide's recorded run, an answer that chose Claude 3 Haiku for these tasks was marked incorrect by the judge model, Claude 3.5 Sonnet. The recommendation concerned the Claude 3 models as of July 2024.